A server running on your Linux or WSL2 machine can be unreachable at localhost from a command that Claude Code runs under Bash sandboxing. The reason is that every sandboxed command receives its own localhost, apart from the computer's. To talk to that server, the command has to leave the sandbox, which also hands it your full access to files and hosts. Match only the command you need, and place that pattern in the `sandbox.excludedCommands` list.